**How to pay for self-serve Claude Enterprise by ACH bank transfer**

Self-serve Claude Enterprise is the version of the Enterprise plan that is purchased online. It can be paid by ACH bank transfer in USD. ACH here is push-based: Anthropic does not pull the money, and your organization sends it from its own bank.

1. **Select ACH.** A new organization picks its payment method while creating the organization at claude.ai/create/enterprise. The choices are ACH bank transfer, credit card, or debit card.
2. **Send the funds.** Open your bank's interface and initiate a transfer to Anthropic's virtual bank account number (VBAN).
3. **Wait for activation.** The plan is not activated until Anthropic has received the payment. This can take up to five business days, so leave that much room before the date on which your team should begin working in Claude.
4. **Buy credits early.** Credits are the prepaid funds that cover usage on self-serve plans. ACH works for credit purchases as well as subscription invoices, but credits bought this way reach your account only after the payment settles.

The choice made at signup is not permanent. You can move between ACH, credit card, and debit card at any time in **Organization settings > Billing**.

Step 1 is different for organizations coming from a Claude Team plan. ACH is not offered during that upgrade, which is paid by credit card. After the upgrade has finished, go to **Organization settings > Billing** and switch to ACH there.